Does switching an agent from `claude-opus-5-6` to `claude-mythos-5-1` cost it the ability to keep talking to the user while a build runs? It doesn't, and the same is true of `claude-mythos-5` and `claude-mythos-5-2`, along with `claude-fable-5-2`, `claude-fable-5-1` and `claude-fable-5`. Each of those six models accepts the `wait` tool, running results (`status: "running"`) and results sent later for the same call. Together these make up async tools on the Claude Messages API, which need no beta header of their own.